Mei leads quality assurance at a publishing firm. Her team's research agent on Amazon Bedrock has been edited several times, and she wants to compare the first configuration with today's. So far she has relied on copies pasted into a spreadsheet.

The Get Agent (Amazon Bedrock) endpoint of the Claude API beta can fetch a particular version of a Managed Agents agent. It accepts an optional query parameter, `version`, which is a number in int32 format. When `version` is omitted, the endpoint returns the most recent version. When it is specified, it must be at least 1, so 0 and negative numbers are not valid.

Mei makes two requests, the first for version 1 and the second for the latest version:

```
GET /anthropic/v1/agents/{agent_id}?version=1
GET /anthropic/v1/agents/{agent_id}
```

She then compares the two returned objects.